# Mod interface additions in Claude Code 2.1.300

Mods extend Claude Code through hooks and interface elements. The 2.1.300 release of October 14, 2026 gave mod authors several new tools for working with the prompt box and the main view.

**Drawing in the prompt box.** Prompt decorations gained `virtualText`. This text was drawn in the prompt box but stayed out of both the draft and the submitted prompt.

**Noticing untyped changes.** The new `prompt.change` hook fired when the text in the prompt box changed without a typed edit. The release listed four such cases: a recalled history entry, a clear, an undo and a plugin's fill.

**Switching the main view.** A mod could now show an agent's transcript in the main view when the user asked for it, and then return:

```js
$.ui.view({ agentId })  // show that agent's transcript
$.ui.view({})           // go back
```

**Right-to-left text.** A mod's `Text` element received a `dir` prop. On Windows and in VS Code's terminal, its rows read in the right-to-left direction and sat flush right.

**Changing workflow agents.** Until this release, the `agent.spawn` hook could do only one thing to a workflow agent, which was to refuse it. Version 2.1.300 let the hook rewrite that agent's `prompt` and `model` as well.

Sharing a finished mod changed too. In the built-in `plugin-authoring` skill, Claude scanned a mod's files for keys before it opened them, and it asked first when the scan would cover a folder outside the project.